Regulatory, Ethical, and Study Oversight Considerations is Section 10.1 of the NIH/FDA protocol template in Anthropic's clinical-trial-protocol skill. Its 12 subsections are informed consent process, study discontinuation and closure, confidentiality and privacy, future use of stored specimens and data, key roles and study governance, safety oversight, clinical monitoring, quality assurance and quality control, data handling and record keeping, protocol deviations, publication and data sharing policy, and conflict of interest policy. After it, Section 10 continues with 10.2 Additional Considerations, 10.3 Abbreviations and 10.4 Protocol Amendment History.